**Fixing issues before human review at Money Forward**

Higher pull request quality and an easier job for reviewers were two results Money Forward saw once developers were able to correct problems ahead of human review. The setup behind this was an internal template, based on the company's style guide, that brought an AI tool into the pull request workflow. When several options were compared side by side, the one whose reviews teams consistently rated most useful was Claude Code, according to Anthropic's case study.